**Q: I launch Claude Code through a little shell script whose only job is to export some environment variables first. It works, but it feels hacky. Can I drop it?**

You can. Claude Code's `settings.json` has an `"env"` field for environment variables, and putting your values there removes the reason to keep a wrapper script around the `claude` command. Claude Code exposes dozens of settings and environment variables, so it's worth looking through the settings reference to see what else you can control. If the variables are meant for the whole team, commit that `settings.json` to git, which is what the Claude Code team recommends for customizations in general. Your colleagues then don't need a copy of your script either.